# Four wrong assumptions about connector review requests

Sign-up from your connector adds a dialog box in Claude that offers **Continue with Claude** to people who add your connector. It is part of signing in with Claude, a Beta Service whose endpoints, parameters, and behavior can change. Here, "the app" means the OAuth app that your live server uses, not a test app. A connector review request is what you submit in the Claude Console to have Anthropic review a connector.

**"Changes to the app can't affect a connector request that is already open."** They can. When a change to the app starts a review of that app, the open connector review request is canceled.

**"Running another test will disturb the request."** Testing on the connector's test page on claude.ai doesn't start a review. The event that cancels an open request is an app change that puts the app into review.

**"A canceled request picks up where it stopped."** The connectors in that request go back to **Test link only** or **Not approved**. You have to ask for the review a second time, and the moment to ask is after the app's review has ended.

**"Only three data settings block Console submission."** Zero data retention, HIPAA readiness, and a customer-managed encryption key are examples of the data settings that keep a Console organization from submitting connectors, so the three don't form a closed list. Take HIPAA readiness: an organization that has it can't send connectors for review through the Console, and it contacts Anthropic support instead. Support is the route for any organization that such a setting affects.